An IT helpdesk agent needs a printer-reset tool only rarely. Its developer adds the tool to the request by hand whenever printers come up, and each time the cached prompt is lost, because modifying tool definitions invalidates the entire cache.

The Claude API's `defer_loading` setting, used with tool search, fits this need. A deferred tool is left out of the system-prompt prefix, the opening part of the request that prompt caching reuses. When the model finds the tool through tool search, its definition is appended inline to the conversation history as a `tool_reference` block. The prefix itself does not change, so the cache is preserved.

The developer marks the printer-reset tool with `defer_loading` and drops the code that edited the tool list between turns.